When a Claude API request says nothing about where inference should run, the workspace decides, using a fallback held in `default_inference_geo`. Suppose a workspace permits both `"global"` and `"us"` in `allowed_inference_geos` and falls back to `"us"`. Requests without `inference_geo` then run on US-based infrastructure, while a request may still pass `"global"` because that value is permitted. Only a geo on the allowed list can serve as the fallback.